Keeping the SDK Secret out of the browser and out of the app is a firm requirement for Zoom Meeting SDK integrations: the secret must never be shipped to either one. Signature generation therefore belongs on the server and nowhere else. This is rule one, "Generate signatures server-side only", in the Meeting SDK Signature Playbook that ships with the Zoom plugin, a partner-built Claude plugin for building and debugging Zoom integrations.